An engineer at a translation agency deploys a new S3 bucket from an old template. The Claude Console's **Test setup** reports "Anthropic could not assume the verify role". The bucket has never passed, and its IAM roles have fixed names like `anthropic-efs-ingest`.

That combination points to an earlier setup file for customer-owned storage in Enterprise Frontier Safeguards (EFS, in beta). Anthropic rejects new buckets with fixed-name roles, and modifying the roles won't get the test to pass. He rebuilds:

1. Delete the storage destination.
2. Restart **Connect storage** with a new bucket name, using the file or values from the dialog. Terraform users work in a new folder and run no apply in the earlier one.
3. If no other bucket uses the earlier roles, he can remove them and then delete the unused bucket.